A marketing manager at a small furniture retailer runs ads on Bing and wants to set up campaigns and check their results from inside Claude, where she already does much of her planning. The Claude marketplace lists a plugin for this job: Microsoft Ads by Markifact. Its purpose is creating, managing and reporting on Microsoft Ads, the advertising platform also called Bing Ads, in Claude. The plugin is made by Markifact, and the marketplace files it under two categories, Marketing and APIs. To get it, she opens the listing at claude.com/marketplace/plugins/microsoft-ads-by-markifact and uses the "Add to Claude" button, which opens in a new tab.